**At what moment does an EFS bucket become committed to our org?**

*We want to experiment a little with customer-owned storage on S3. Where's the point of no return?*

It's the first use of the bucket. In Enterprise Frontier Safeguards (EFS, beta), where customer-owned storage keeps a workspace's Sealed Safety Data in your own Amazon S3 bucket, first use means any of these:

- selecting the bucket for a workspace and saving
- creating a workspace with it
- in the Admin API, the first attach request that succeeds

That action ties the bucket, its name, its key, and its roles to the Anthropic organization. Treat the tie as permanent, and don't plan on another Anthropic organization using any of those four for customer-owned storage. Confirm you're in the intended organization before you save or attach.